Which operations need a second approver? The lead developer of a brewery's production-scheduling assistant is sorting changes to the company's own encryption key by whether a mistake could be taken back.

For customer-managed encryption keys (CMEK), where the key lives in the customer's key management service (KMS) and Claude keeps a record pointing to it, the sorting comes out this way:

- **Reversible:** disabling the key or revoking Anthropic's access. Re-enabling the key or restoring access reverses it, although failed requests aren't retried and retention periods aren't paused.
- **Nothing to undo:** rotating key material within the same key. Earlier key versions should stay enabled.
- **Permanent:** attaching the key, and deleting its record in Claude.
- **Beyond Anthropic's help:** deleting the key in the KMS, since Anthropic keeps no copy.

Attaching, record deletion and KMS deletion go on the two-approver list.